**Does read-only access include Safety Cases?**

*The Safety Cases read routes are HTTP GETs, so `Get*` and `List*` cover them on Claude Platform on AWS, yes? Our reviewer has `AnthropicReadOnlyAccess`.*

No. The Safety Cases API, which serves review of messages flagged by automated safety monitoring, uses action names that start with `Reveal` or `RespondTo`:

```text
aws-external-anthropic:RevealAccountComplianceReviewCases
aws-external-anthropic:RevealAccountComplianceReviewNotices
aws-external-anthropic:RevealAccountComplianceReviewItem
aws-external-anthropic:RespondToAccountComplianceReviewCase
```

`Get*` and `List*` match none of them. Allowing those wildcards grants no Safety Cases access, and denying them blocks none either. `AnthropicFullAccess` is the sole managed policy containing these actions, so your reviewer's policy lacks them. Grant the needed actions by name with `Resource: "*"`.